**The Grasp connector's tools, compared by group**

The Grasp connector, which the Claude marketplace lists for finding, screening and analysing private-market opportunities, gives Claude sixteen tools. Every name begins with the prefix `grasp_`. They fall into five groups of unequal size.

| Group | Count | Tools |
|---|---|---|
| Building and changing tables | 5 | `grasp_create_table`, `grasp_import_table`, `grasp_compose_table`, `grasp_update_table`, `grasp_add_research_column` |
| Reading, querying and exporting tables | 6 | `grasp_get_table`, `grasp_list_tables`, `grasp_get_table_rows`, `grasp_query_table`, `grasp_describe_table`, `grasp_export_table` |
| Contact and company lookups | 2 | `grasp_search_contacts`, `grasp_get_company` |
| Jobs | 2 | `grasp_check_job_status`, `grasp_cancel_job` |
| Documentation | 1 | `grasp_read_docs` |

Tables dominate the set. Eleven of the sixteen tools deal with them, and the two table groups divide by direction. One group puts a table together or alters it, by creating, importing, composing, updating or adding a research column. The other group gets information back out, by fetching a table or its rows, listing tables, describing one, querying it or exporting it.

The remaining five tools have no table in their names. Two of them look up people and firms: `grasp_search_contacts` for contacts and `grasp_get_company` for a company. Another pair handles jobs, with `grasp_check_job_status` to check on one and `grasp_cancel_job` to cancel it. Documentation has a single tool, `grasp_read_docs`.